The flashcards skill in Anthropic's law-student plugin writes each card as a markdown block. The question covers one concept, the answer gives the rule in one or two sentences, the bucket (learning stage) starts at `new`, the next review is set to today's date, and notes are optional. The template is:

```markdown
### Card [N]
**Q:** [question — one concept, one card]
**A:** [answer — the rule, one or two sentences]
**Source:** [outline section, casebook page, class note date]
**Bucket:** new
**Last reviewed:** —
**Next review:** [today's date]
**Notes:** [optional — distinctions, exceptions, traps]
```